Registering a return address when the port keeps changing

Setting up Workforce Identity sign-in for Claude Desktop on 3P with Google Cloud's Agent Platform (formerly Vertex AI), a cloud engineer named Hamid notices that the local port differs at every login. His company uses Microsoft Entra ID, and he considers registering a long list of possible ports.

One entry is enough. The operating system picks the port on each sign-in, and some identity providers permit loopback redirect URIs on any port. This is the RFC 8252 native-app pattern, which Entra ID supports under the **Mobile and desktop applications** platform. For such a provider, Hamid registers the URI without a port:

```
http://127.0.0.1/callback
```

He leaves the `redirectPort` field of `inferenceVertexWorkforceOidc` unset. That field is for providers such as Okta or PingFederate, which require an exact registered redirect URI.